**The same US regional Claude call in a TypeScript app and a Python job**

A team with code in both languages writes nearly identical US regional requests to Claude on Amazon Bedrock's `bedrock-runtime` endpoint: `client.messages.create` receives `us.anthropic.claude-opus-4-6-v1`, `max_tokens` and `messages`. Pinning the SDK version matters for this model, since the newest SDK defaults to API version `2026-10-21`, which can draw a 400 error from models numbered 4.6 or lower. The import differs by language, although the client is called `AnthropicBedrock` in each.

```typescript
import AnthropicBedrock from "@anthropic-ai/bedrock-sdk"; // default export

const client = new AnthropicBedrock({ awsRegion: "us-west-2" });
const message = await client.messages.create({
  model: "us.anthropic.claude-opus-4-6-v1",
  max_tokens: 256,
  messages: [{ role: "user", content: "Name three prime numbers." }]
});
```

```python
from anthropic import AnthropicBedrock

client = AnthropicBedrock(aws_region="us-west-2")
message = client.messages.create(
    model="us.anthropic.claude-opus-4-6-v1",
    max_tokens=256,
    messages=[{"role": "user", "content": "Name three prime numbers."}],
)
```